**A print queue planner that wants its schedule looked over**

A 3D-printing shop has an agent that assigns jobs to machines. The developer currently copies finished schedules into a separate chat with another model to ask whether they make sense. It would be better if the agent could ask while it works.

An advisor in Claude Managed Agents (beta) does this. It is a model that the session's primary thread can consult mid-turn for strategic guidance: planning an approach, moving past an obstacle, or reviewing work before finishing. The agent still does the work.

The `advisor` setting sits in the agent's `multiagent` block and is disabled by default. Enabling it takes exactly two fields, `type` and `model`:

```json
{
  "multiagent": {
    "type": "multiagent_20261001",
    "advisor": { "type": "enabled", "model": "claude-opus-5-6" }
  }
}
```

With this type, `subagents` and `workflows` default to enabled. Advisor models aren't available on Amazon Bedrock.